Two price tiers apply to the Haiku model that Claude Code 2.1.293 introduced: $0.10/$0.50 per Mtok (million tokens), rising to $0.50/$2.50 when a prompt is over 100K. The model offers a 1M context, and Anthropic's changelog for that release named it the new default Haiku on the Anthropic API. It is Claude Haiku 5.5, identified as `claude-haiku-5-5`.